A `rating` of `passed` in the Compliance API's Security posture response does not guarantee that the control meets its recommended value. Every control with an accepted risk in effect is rated `passed` too, and its `status` is `failed_check_accepted_risk` or `attested_accepted_risk`. The `descriptive` rating needs a similar second look, since it can hide a control that could not be read. Such an entry has `status` `not_evaluated`.